**Receiving GitHub events over MCP without a forward proxy**

A client can get pull request events from a GitHub MCP server with no forward proxy, and the way GitHub reaches the server stays the same. One option skips the subscribe call entirely: the SDK repeatedly sends the subscription inline and reads events from each response, using `events/poll`. The other option needs no keepalive refresh and delivers each event as one `notifications/events/event` from the server, after the client opens `events/stream`. These are the poll and push modes as applied to the GitHub example in MCP SEP-3415 (Events extension, created 2026-10-05).